# Comparison: the eval CLI and the Console in the StockPilot workshop

Participants in Anthropic's StockPilot workshop (Code with Claude 2026) judge their changes to an inventory agent on Claude Managed Agents with two instruments. In the workshop's words, "The eval CLI tells you PASS/FAIL. The Console shows you *why*."

| | Eval CLI | Console |
|---|---|---|
| Question answered | Did the task pass? | Why did it turn out that way? |
| What you see | A verdict per task | Every tool call, every Bash command run in the sandbox, the skill files loaded |
| When it is used | Before an edit for a baseline, and again after | After a run, by opening the new session |

**The CLI.** `uv run evals --agent before` tests the original agent on all 12 tasks, locally on the raw Messages API, in about 9 minutes and with no deploy. The expected score is about 71%: F1 fails on wall budget, F2 fails with "confidence stated qualitatively", F3 comes back PASS-SLOW, and R2 usually fails. Later runs use `uv run evals --agent starter --task <subset>`. Participants may skip baseline runs of F1 and R9, the slow tasks, because `evals/baseline_starter.json` holds their numbers.

**The Console.** A session is created by a command such as this one:

```bash
uv run stockpilot --agent starter "What's the stock for SKU-0042 at WH-EAST?"
```

After a refresh, the session is listed under the agent with its full transcript, which the workshop treats as its debugging surface.

**Together.** The iteration loop uses both: edit `agents/starter/agent.py`, update the config with `uv run deploy starter` (about 15 seconds), compare eval results from before and after, and read what the agent actually did.